A plumber wants Claude to write up job estimates in a consistent way and has decided to make a skill for it. He has never built one, so he asks what the process looks like from beginning to end and how it finishes.

Anthropic's skill-creator skill, in the `anthropics/claude-plugins-official` GitHub repository, lays out a core loop for Claude to follow:

1. Figure out what the skill is about.
2. Draft or edit the skill.
3. Run claude-with-access-to-the-skill on test prompts.
4. Evaluate the outputs with the user.
5. Repeat until both Claude and the user are satisfied.
6. Package the final skill and return it to the user.

The stopping condition includes the plumber, since the instruction reads "Repeat until you and the user are satisfied." Packaging comes after the repetition ends, and it uses the skill's `package_skill.py` script, which produces a `.skill` file.